**I run a small sales team, and I've heard the Unify plugin for Claude only looks up contact details. We'd still do the rest by hand, right?**

No, contact lookup is one of four steps. According to its Claude marketplace listing, connecting Unify to Claude lets you run your outbound (the prospecting and outreach that your team initiates) end to end. You can build target lists, enrich the contacts with verified emails and phone numbers, draft personalized sequences of outreach, and sync it all back to your CRM, the customer relationship management system where your team keeps its records. The listing's verb for sequences in that workflow is "draft."